# Comparison: two form listeners in the Zoom Meeting SDK Web skill

The partner-built Zoom plugin in Anthropic's knowledge-work-plugins repository includes the Zoom Meeting SDK Web skill, which covers embedding Zoom meetings in web apps. Two of its helper utilities attach a listener to a page element, and they do different kinds of work.

| | Invite-link helper | Language helper |
|---|---|---|
| Element ID | `meeting_number` | `language` |
| Event | `input` | `change` |
| Purpose | Accepts a full pasted invite link | Switches interface language at runtime |
| Method | Regular expressions | Three `ZoomMtg` calls |

The invite-link helper handles text and makes no SDK call. It strips non-digit characters from the pasted value and then looks for the meeting number, which has 9 to 11 digits, with `/([0-9]{9,11})/`. It also searches the link for the `pwd=` parameter and, on a match, fills the password field with the captured value.

```javascript
const pwdMatch = e.target.value.match(/pwd=([\d,\w]+)/);
if (pwdMatch) {
  document.getElementById('password').value = pwdMatch[1];
}
```

The language helper, in contrast, calls the SDK through `ZoomMtg`, the object used in Client View, the SDK's full-page mode. It takes the selector's new value and loads, reloads and re-renders, in that order.

```javascript
const lang = e.target.value;
ZoomMtg.i18n.load(lang);
ZoomMtg.i18n.reload(lang);
ZoomMtg.reRender({ lang });
```

In both snippets, `e` is the event passed to the listener. For an error code that the SDK itself reports, the skill's reference is `troubleshooting/error-codes.md`, and its index places the Zoom Meeting SDK Web error codes in the 3000-10000 range.